**Writing onboarding notes for new hires here. Is there one quickstart for Claude on Google Cloud that I can link, or do I need several?**

You need two links, or one if your team uses a single offering. Claude is available through a Google Cloud project in two ways, and each has its own getting-started guide that walks through a first request.

- Claude Models on Google Cloud (Anthropic managed), where Anthropic operates the Claude API, has a guide that goes from account setup to a first request: https://platform.claude.com/docs/en/build-with-claude/claude-models-on-google-cloud/anthropic-managed
- Claude Models on Google Cloud (Google managed), where Google operates Claude models within Agent Platform, has a guide that goes from SDK installation to a first request: https://platform.claude.com/docs/en/build-with-claude/claude-models-on-google-cloud/google-managed

The request formats differ. Anthropic managed puts `model` in the request body, while Google managed puts it in the URL.